**The legacy usage report gave me hourly tokens for this morning, so I figured its sibling `cost_report` would give me hourly dollars. Why does it end yesterday?**

The two legacy Anthropic Admin API reports behave differently. `GET /v1/organizations/usage_report/messages` has hourly and per-minute buckets, but `GET /v1/organizations/cost_report` is daily and stops at the last UTC midnight. Today's spend is never in it.

Same-day dollars come from one place, the beta `GET /v1/organizations/analytics/cost` endpoint of the Usage and Cost Analytics API. Even there, the figures are complete only up to the `data_refreshed_at` value in the response. That data typically lands within 4 hours and can take up to 24, so show the `data_refreshed_at` time next to any "today" figure.